Versioning changes what a delete means in a customer-owned Amazon S3 bucket for Enterprise Frontier Safeguards (EFS, beta). The bucket keeps versions, so when Anthropic's maintenance role deletes an object, the result is only a delete marker, with the old version still stored. Permanent removal falls to the bucket's lifecycle rules. They erase each old version no sooner than 3 days later and afterward remove the delete marker.